FORMS.md is a file in the pdf skill of Anthropic's anthropics/skills GitHub repository, and it holds Claude's instructions for filling out PDF forms. It opens with a bold warning: "CRITICAL: You MUST complete these steps in order. Do not skip ahead to writing code." The first step is to check whether the PDF has fillable form fields, using a script run from the directory that contains FORMS.md:

```
python scripts/check_fillable_fields.py <file.pdf>
```

The result decides which set of instructions Claude follows next, "Fillable fields" or "Non-fillable fields".